Forty items sit in the "needs a human" folder of a sports club's newsletter tool. Each is a table or graphic that Claude produced in a chat and that now returns 404. The developer wants the tool to sort them automatically.

The Claude Compliance API supports a fixed procedure for a missing generated file or artifact. Look up the chat that the ID came from with Get chat messages, then take the first step that matches:

1. If `deleted_at` is populated, or a `claude_chat_deleted` activity in the Activity Feed names the chat, the content is gone. Remove the ID from the queue.
2. If the lookup returns 404, handle it as a chat-not-found error. Retention-policy deletions leave no `claude_chat_deleted` activity.
3. If the chat isn't deleted, compare the ID with the `generated_files` and `artifacts` arrays on its messages. A file no longer listed might have been deleted on its own.